One blank remains in the provisioning script for a community garden's plot-assignment service. The variable name ends in "token," and the volunteer filling it in wonders where such a token comes from.

The host's own identity provider issues it. When MCP tunnels on Claude Platform (research preview) are installed with programmatic access, the setup component authenticates through Workload Identity Federation, and `ANTHROPIC_IDENTITY_TOKEN` carries an OIDC JWT from a provider such as a cloud VM metadata server or SPIFFE.

Getting there takes three steps, detailed in the Workload Identity Federation guide for each provider: register the issuer, set the subject on the federation rule (the rule with the `fdrl_...` ID), and mint the token. One value deserves a careful check, because the audience requested at minting has to match the audience on the rule. The volunteer exports the JWT and runs `docker compose run --rm setup`.